"It says the migration guide has nothing on connection pooling, but I'm looking at that heading in my browser right now." A backend developer working in Claude Code hits this while upgrading a database driver, and starts pasting paragraphs into the chat by hand.

Pasting isn't necessary. WebFetch, the Claude Code tool that looks things up on web pages, usually hands Claude an answer to a question about the page rather than the full text, so content that Claude didn't ask about can go unnoticed. The fix is to ask Claude to fetch the page again and tell it what to look for: "Fetch the guide again and find the part on connection pooling."

If he wants the raw page, he asks Claude to run `curl` on the URL through the Bash tool, which executes shell commands in his environment.